**Modeling Access Transparency events as one TypeScript type**

Two activity types on the Compliance API Activity Feed belong to Access Transparency: `anthropic_access`, for a human view of covered content by Anthropic personnel, and `cmek_preserve`, for content preserved beyond the standard retention window. They carry the same fields and differ only in `type`, so a single definition describes both.

```typescript
type ReasonCode =
  | "safety_review"
  | "incident_response"
  | "policy_violation_investigation"
  | "csae_report";

interface TransparencyEvent {
  id: string;
  type: "anthropic_access" | "cmek_preserve";
  created_at: string;
  accessed_at: string;
  organization_id: string;
  organization_uuid: string;
  actor: { type: "anthropic_actor"; email_address: null };
  resource_details: { type: string; id: string | null };
  accessor_department: string;
  reason_code: ReasonCode;
  transparency_log_leaf_index?: number;
}
```

The interface lists the fields of a sample preservation event, in which `accessor_department` is `"Safeguards"`, `reason_code` is `"policy_violation_investigation"`, and `resource_details` has type `"message"` with an `id` beginning `msg_`. The last field is optional because it is present only when the event has a leaf in the organization's transparency log (beta).

A union suits `reason_code` because the set is closed at four values. The first two describe views, during a usage-policy or safety investigation and during an incident affecting the organization. The last two describe preservation, during a Trust and Safety policy-violation investigation and as evidence for a child safety report. If Anthropic adds a code, it will update the Access Transparency page, and the union needs the new member.

Fetching is equally uniform. Send a GET request to `https://api.anthropic.com/v1/compliance/activities` with `activity_types[]=cmek_preserve`, `limit=50` if you want that page size, and the headers `x-api-key: $ANTHROPIC_COMPLIANCE_ACCESS_KEY` and `anthropic-version: 2026-10-21`. Changing the filter value to `anthropic_access` returns access events instead.